**Picking a location and billing project on Google Cloud**

Sending model calls from a self-hosted Claude Managed Agents server to Claude Models on Google Cloud (Google managed) involves choosing a place and a project. The place, a mandatory setting called `region`, is an Agent Platform location that offers your models (`us-east5`, for example) or `global`. The project where calls run and are billed goes in `project_id`. If your account has a model under a different ID, `model_id_overrides` maps it, as in `claude-haiku-4-5: claude-haiku-4-5@20251001`. All of these sit under `inference:` next to `provider: vertex`.